`require_host_approval` stays on in the config built by `run_morning_digest.py`, the script in Anthropic's commerce-agents repository that runs the merchant digest with no operator. The session for the run also starts with nothing approved. Because of these two conditions together, a repeat run of the scheduled digest is able to stage a change but can never apply one.